**Q: We build tooling for a client who has their own Anthropic organization. Can our federation rule name their workspace so the usage lands on their bill?**

No. In Workload Identity Federation, the rule's `workspace_id` (a tagged ID such as `wrkspc_...`) does determine whose quota, billing and rate limits apply to tokens minted under that rule, so you have the purpose right. The workspace must belong to the same organization as the rule, however, which excludes one owned by your client's organization.

A second condition applies even inside your own organization: the service account that the rule targets has to be a member of the named workspace. When creating a rule, `workspace_id` is required unless `applies_to_all_workspaces` is `true`.